**Q: We deny some paths with `sandbox.filesystem.denyRead`, yet a developer's Bash command in Claude Code read one anyway. How is that possible?**

Check whether the developer set `sandbox.filesystem.allowRead` in their own Claude Code settings. Sandboxed commands can read the paths listed there, even when your organization denies them with `sandbox.filesystem.denyRead`, with `Read` deny rules, or with **Block reads outside working directories** in the Enterprise Admin Console. Claude's file tools aren't affected and still follow your `Read` deny rules and **Block reads outside working directories**. Setting `sandbox.filesystem.allowManagedReadPathsOnly` to `true` in the computer's managed settings stops the override for `denyRead` and `Read` deny rules. Skip that key if you use **Block reads outside working directories**, because that setting then doesn't reach sandboxed commands.